**Help that only counts when it is asked for**

A coding agent on a lower-cost Claude model may handle routine edits well and get stuck only when a difficult design choice appears. Giving it a second model to consult at those moments is the advisor strategy. Its benefit depends entirely on the main model choosing to consult, so measure how frequently that happens. Before committing, also work out what the workload costs when the advisor's model runs it alone at low effort.